**Q: I'm moving from hosted Claude Managed Agents to a self-hosted server. What changes when I create scheduled deployments?**

The creation process stays the same: point your client at your own server, then create the scheduled deployment as you would on the hosted service. What differs is the input that the self-hosted server accepts:

- **Initial events:** user messages only.
- **Resources:** memory stores only.

As a result, a scheduled deployment on your server can't use a repository or an uploaded file. Review any recurring job that depends on either one before you move it, since only user messages and memory stores can be supplied to its runs.